**Is a managed-settings.json baked into the Dockerfile tamper-proof?**

*If I copy Claude Code's managed settings into our dev container image from the Dockerfile, engineers can't get around them, correct?*

Not quite. The install step itself is simple:

```dockerfile
RUN mkdir -p /etc/claude-code
COPY managed-settings.json /etc/claude-code/managed-settings.json
```

Claude Code on Linux reads `/etc/claude-code/managed-settings.json` and gives it the highest precedence among its settings. The weak point is where the Dockerfile is stored. It's a file in the repository, so anybody who has write access can alter those lines or remove them entirely.

When you want the policy to live outside the repository, deliver it through server-managed settings rather than through the Dockerfile.